Half-configured mail credentials can block startup on a self-hosted Claude Managed Agents server. It happens when the settings file has a `mail` section with `mail.username` but no password, or the reverse, and you set `serve: true` yourself for risk detection, the feature that reviews agent sessions for risky acts. That explicit value also prevents startup with a `retention_age` below `672h` or a setup for several tenants. Without any value for `risk_detection.serve`, a server that can run the feature offers it. To switch it off, write:

```yaml
risk_detection:
  serve: false
```